**Archived the wrong agent by mistake this morning. Where's the unarchive call?**

There isn't one. In Claude Managed Agents (beta), archiving is permanent. The Python SDK call is:

```python
archived = client.beta.agents.archive(agent.id)
```

After it runs, the agent is read-only for good, and the API rejects updates to it. Sessions that were already running on that agent keep going, so work in progress isn't cut off. What you lose is the ability to start anything new with it, since no new session can reference an archived agent. For future sessions you'll need a different, unarchived agent, so check the agent ID before archiving.